A support analyst at a translation company opens the proxy logs and finds `=?base64?5pel5pys6Kqe?=` where she expected Japanese text. She suspects corruption.

The value is intact. In the Model Context Protocol (MCP), SEP-2243 (created 2026-02-04, Final) mirrors tool parameters marked with `x-mcp-header` into `Mcp-Param-{Name}` headers on the Streamable HTTP transport. A string with a leading or trailing space, a leading tab, a newline, a carriage return or non-ASCII characters is Base64-encoded inside the wrapper `=?base64?{value}?=`:

```
"日本語"      ->  Mcp-Param-Text: =?base64?5pel5pys6Kqe?=
" us-west1"  ->  Mcp-Param-Region: =?base64?IHVzLXdlc3Qx?=
```

To read the original, she decodes the part between `=?base64?` and `?=`. Base64 is only an encoding and provides no confidentiality, so anyone who sees the header can do the same. SEP-2243 is a historical record, and the current MCP specification holds the authoritative requirements.